**My session containers run on the same machine as the quickstart stack, so `ANTHROPIC_BASE_URL=http://127.0.0.1:8400` should carry over unchanged, shouldn't it?**

It doesn't carry over. `http://127.0.0.1:8400` is the address that a client or worker process on the quickstart machine uses for the self-hosted Claude Managed Agents server, but a per-session worker container can't reach the server there. Copying that value into the container is a mistake even though the admin CLI may have printed it.

For each session's container, set `ANTHROPIC_BASE_URL` to an address of your server that the container itself can reach. This is one of three changes for production workers, where each session gets its own container running `ant beta:worker run`. The other two are withholding `ANTHROPIC_ENVIRONMENT_KEY` and passing the work item's secret instead.